**Project plan with exit criteria: EFS on a single user profile**

This plan is for a team adopting Enterprise Frontier Safeguards (EFS) on Claude Platform with one user profile for its entire application.

**Entry conditions.** The plan is valid only if the team holds the key and bucket and also answers No to the question about its end users. Meeting just one of the two isn't enough. The profile is then restricted to use with that key and bucket.

**Out of scope.** No milestone covers the eligibility check or the eligibility mark, because this path skips both.

**Milestone 1: organization.** Set up the organization if that hasn't happened, doing the workspace step in the Claude Console. *Exit:* a workspace with EFS on exists.

**Milestone 2: approval.** Get one user profile approved for the whole application. *Exit:* Anthropic has approved the profile. A profile that already holds this approval meets the criterion.

**Milestone 3: requests.** Add the profile's ID to every request in the `anthropic-user-profile-id` header, through the workspace with EFS on. *Exit:* no request path omits the ID.

**Milestone 4: verification.** Start this only after milestone 2 is closed, since the test belongs after the approval. Send test requests and inspect the bucket. *Exit:* new objects have appeared in the bucket.

**Launch.** Real traffic begins after milestone 4. If the bucket shows nothing new, the milestone stays open and the launch date moves.